**Resumable Messages and unfinished thinking blocks**

Resumable Messages affects what a Claude API response contains when Claude's thinking hasn't finished. With the feature turned on, an incomplete `thinking` block doesn't appear in the response's `content`. The block has no signature, and an application can't send it back in a later request. Only the Resumable Messages token continues that unfinished thinking.